To avoid keeping two copies, Lucho, the sole IT person at an architecture practice, leaves the firm's add-on in a shared tools folder and points a symbolic link at it. He also links a style guide from elsewhere on the disk into the add-on's folder. In Claude Desktop on 3P the add-on loads, but the style guide is absent.

The organization plugins directory (`org-plugins/`) handles these two links differently. If a plugin's folder is itself a symlink, Claude Desktop follows it. Because only administrators should be able to modify what this directory supplies, Lucho must protect the link's target, its contents, and the folders that hold it in the same admin-only way as `org-plugins/`.

Inside a plugin, Claude Desktop skips symlinks that point outside the plugin. The style guide needs to be a real file within the plugin's folder.